**We're a Google Cloud shop and our code lives in GitLab. What do we need in place on Google's side before Claude Code can run in our pipelines?**

Running Claude Code GitLab CI/CD (beta) on Google Cloud's Agent Platform starts with a Google Cloud project that meets two conditions: Google Cloud's Agent Platform API is enabled, and Workload Identity Federation is configured to trust GitLab OIDC. Workload Identity Federation is what allows GitLab CI jobs to impersonate a service account without stored keys. You also need that service account itself. Make it a dedicated one, and give it only the Agent Platform roles that are required. In GitLab, CI/CD variables such as `GCP_WORKLOAD_IDENTITY_PROVIDER`, `GCP_SERVICE_ACCOUNT` and `GCP_PROJECT_ID` identify these resources.